Last quarter, an administrator at an insurance company on Claude Enterprise limited a bundle of claims workflows to the claims team for use in Claude Cowork. Now adjusters ask whether they can use the same workflows in ordinary chat, and the administrator braces for a second round of setup.

None is needed. Group targeting already set up for Cowork carries over to chat with no extra steps.

On Enterprise plans, skills (packaged workflows) can be bundled into a plugin that is assigned to a group. Skills provisioned this way appear for the group's members in chat, both on the web and in the "Chat" tab in Claude Desktop, and in Claude Cowork. They also appear in Claude Code in the terminal, provided the user signs in with their Claude account.